`qty_suspect_is_minimum` is a required boolean in the NCR contract of Anthropic's claude-for-manufacturing plugin. When traceability is incomplete, the contract widens the suspect scope of a nonconformance report and has it say why, to prevent narrowing scope to make the number look better. If the widened number is still only what can be counted and the honest scope has no known upper bound, this flag is true and every printed instance says "at least": "at least 660 (3 work orders x 220 ordered); other work orders on heat H-4140-2291 not yet ruled out".